Stopping an agent through Keycloak starts with the operator of the self-hosted Claude Managed Agents deployment naming the users involved. The Keycloak administrator then disables each of them. A token issued before that point can work for 5 more minutes. The exception is an MCP server that introspects the token each time, for which that extra window doesn't apply.